Picking a model that the organization isn't offered while setting up a Slack channel can produce the message "settings.model: must be a model the organization is offered" from the Claude Tag API, which is in beta and limited to Claude Enterprise organizations. The channel itself was set up, and its ID is in `slack_channel_id` under `error.details`. The error's type is `invalid_request_error`, and the `error_code` next to the channel ID is `slack_channel_set_up_settings_refused`.